A game studio exposes its build dashboard to Claude from a Kubernetes cluster, and an engineer created the credential's Secret by hand. After the value leaks in a screenshot, her first idea is to edit that Secret in place.

When you store the connect token yourself on a Helm install of a Claude Enterprise MCP tunnel, the procedure is to switch to a new Secret. With the replacement token from an Owner in hand, she works in this order:

1. Record the old name from `tunnel.connectTokenSecret` in `values.yaml`.
2. Create a new Secret holding the new connect token.
3. Set `tunnel.connectTokenSecret` to the new name.
4. Apply the change, then wait until old pods are gone and new ones are Ready.
5. Check which Secret each pod reads, continuing only if it is the new one alone.
6. Delete the recorded old Secret, keeping the `mcp-tunnel` Secret.